With two minutes before a call, Rafael, a portfolio manager, needs a fast way to see whether a grid of twenty-five prices agrees with the headline valuation. In a discounted cash flow model that follows the dcf-model skill, from Anthropic's anthropics/financial-services repository, he can look at the middle of the grid. A sensitivity table there is a 5×5 grid whose axes are centered on the base case assumptions. The skill says the formula output of the center cell must equal the model's actual implied share price from the valuation summary. Claude is also told to give that cell a medium-blue fill (`#BDD7EE`) and a bold font, so that the base case is visually anchored. Rafael can compare the blue cell with the summary's price directly.